"How would I even know the history was shortened?" asks Amara, who maintains a literature-screening agent for a university lab. She logs each turn but is unsure which numbers reveal that the SDK has condensed the conversation.

Her agent uses `compaction_control`, the Anthropic Python SDK parameter (0.74.1 or later) for automatic context compaction, which replaces past messages with a summary once a token threshold is crossed. Two logged values show the event: the message count and the input tokens per turn. In the Claude Cookbook support-ticket run from November 24, 2025, the second compaction took the history from 15 messages down to 1, the summary message. Turn 24 had sent 4,914 input tokens, and turn 25 sent 2,077. A falling message count is the sign to watch for.

Teams on Opus 4.6 are advised to use server-side compaction instead.